The ramp skill, which onboards students in Anthropic's legal-clinic plugin (anthropics/claude-for-legal), gives Claude the instruction "Don't lecture — check understanding." Its sample question asks what the student does if a client comes in with an eviction notice but also mentions being undocumented. The answer the skill supplies is that both issues get noted in intake, and that the immigration question may need a referral or a flag to the professor, depending on the clinic's scope.